A Go service reviews pull requests with Claude Fable 5.2 on the Claude API. The team wants Claude Opus 4.8 to take over any review declined on policy grounds, with no second call from their code.

Server-side refusal fallbacks, a beta feature, re-serve a policy decline with a fallback model inside the same call. In the Anthropic Go SDK, use `client.Beta.Messages.New` and supply both the beta and the `Fallbacks` list:

```go
resp, err := client.Beta.Messages.New(ctx, anthropic.BetaMessageNewParams{
    Model:     "claude-fable-5-2",
    MaxTokens: 16000,
    Betas:     []anthropic.AnthropicBeta{anthropic.AnthropicBetaServerSideFallback2026_07_01},
    Fallbacks: anthropic.BetaFallbacksParamUnion{
        OfBetaFallbackArray: []anthropic.BetaFallbackParam{{Model: anthropic.ModelClaudeOpus4_8}},
    },
    Messages: messages,
})
```

`messages` is the review conversation as a `[]anthropic.BetaMessageParam`. Besides the Claude API, this parameter is documented only for Claude Models on Google Cloud (Anthropic managed).